The seccomp isolation layer of Anthropic Sandbox Runtime (srt) on Linux keeps a command in the namespaces made for it, using a second filter beside the Unix-socket one. This filter returns `EPERM` for `unshare` and `clone` with the user-namespace or mount-namespace flag, and for `setns`, `mount`, `umount2`, `pivot_root` and the newer mount calls. It answers `clone3` with `ENOSYS`, which sends libc and the language runtimes to `clone`. The layer also sets `user.max_user_namespaces` to zero in the helper's own user namespace.